A developer who tried a modern terminal app in 2022 opens it again after a long break and finds code editing and several agents inside. He asks a colleague when it stopped being only a terminal.

The app is Warp, and Anthropic's Warp case study dates the shift to 2024. That year Warp began evolving its flagship product from a terminal into an agentic development environment, a workbench for running, managing and scaling agents. The change had three parts. Warp optimized the Warp Agent, its own coding agent, for complex coding tasks. It added support for multi-agent workflows. It also put code editing directly into the terminal. The editor and the multiple agents that the developer noticed both belong to that evolution.